**I've run SEO for years and I'm picky about tools that act on my sites. My understanding is that the SEO by Markifact plugin for Claude can submit sitemaps, but that it asks me before making a change. Do I have that right?**

Yes, going by its listing in the Claude marketplace. SEO by Markifact relies on what the listing calls Markifact's SEO MCP, which is described as inspecting indexing and submitting both sitemaps and URLs. On approval, the listing's wording is "Every change waits for your approval." So the plugin does more than report on a site, but by the listing's account no change goes ahead until the user has approved it.